`XDG_CONFIG_HOME` is the setting to check when the `anthropic` Ruby gem keeps returning 401 errors from the Claude API after an `ant auth login` sign-in has been renewed. In that situation the `ant` CLI and the gem may be reading different configuration folders. This check comes after the usual remedies for gem versions through at least 2.22.0, namely `ant models list` and, if that fails, signing in again.